`run_tests` and `list_packages` are stand-ins in Anthropic's async tool loop tutorial for the Claude Messages API: the first is slow and runs in the background, and the second is answered right away. An application replaces both with its own tools. One habit of `run_tests` should carry over. Its output begins with the package's name, and real tools should likewise repeat whatever identifies the work, in error output as well as in normal output.